Reading back through a long Claude Code conversation in fullscreen mode, Kenji notices that PageUp moves only half a screen. He reviews lengthy logs and wants each press to move a whole one.

Half a screen is the designed behavior. In the `Scroll` context, available when fullscreen rendering is enabled, `scroll:pageUp` (PageUp) and `scroll:pageDown` (PageDown) scroll half the viewport height. `scroll:halfPageUp` and `scroll:halfPageDown` do the same thing; they are unbound and exist for vi-style rebinds.

For the full viewport height, Kenji needs `scroll:fullPageUp` and `scroll:fullPageDown`, which also have no default keys. He runs `/keybindings` and assigns them in `~/.claude/keybindings.json`:

```json
{
  "bindings": [
    {
      "context": "Scroll",
      "bindings": {
        "meta+k": "scroll:fullPageUp",
        "meta+j": "scroll:fullPageDown"
      }
    }
  ]
}
```

The change takes effect without restarting Claude Code.